**Facts that change too fast for the cached prefix**

A coding harness sees that the user switched on auto-approve, that two files changed on disk, and that the token budget has sunk below its threshold. Claude Opus 5.5 should treat each of these as an operator-level fact. Freshness notes, session deadlines and tool-availability changes need similar authority. None of them fits the top-level `system` field, because each update there would invalidate the prompt cache. The Messages API lets the harness report them in a mid-conversation system message instead.

```json
{"role": "system", "content": "Auto-approve is now on. utils.py and main.py changed on disk."}
```